An engineering director at a logistics company is tired of watching work stall between the moment a ticket is filed and the moment the fix reaches customers. She wants a product built on Claude that covers that whole path without cutting her team out of the decisions. In the Claude Marketplace on claude.com, Cosmos by Harness appears under the label "Software factory platform" and is marked "Powered by Claude". Its listing calls it a software factory, which here means a system that takes engineering work from ticket to production. The tagline reads: "Your software factory, ticket to production with agents working autonomously and humans in the loop." That covers both halves of her goal, as described by the listing: agents carry the work forward by themselves, and people remain part of the process.